Dispatchers at a regional ambulance-parts distributor want to ask Claude about stock levels held on an internal server that the public internet can't reach. The company's developer has built a Model Context Protocol (MCP) server for the inventory and needs to know what stands between it and claude.ai.

An MCP tunnel lets a private MCP server be added to claude.ai as a custom connector, and three conditions apply. First, the organization must be on Claude Enterprise, the only plan that offers MCP tunnels in claude.ai. Second, Anthropic must turn tunnels on for the organization, which happens only through a request to the Anthropic account team that includes the organization ID from **Organization settings > Organization and access**. Third, the organization's compliance configuration must allow tunnels, since some, such as the HIPAA configuration, exclude them. Once access is granted, an Owner sees **Tunnels** in **Organization settings**.